**What order of steps tears down a Claude Managed Agents session cleanly when it still has workflows open? I'm new to this.**

End the runs first, then remove the session. A workflow run is a background execution of a program that the agent wrote to coordinate other agents, and while one is open an archive or delete might return 400.

1. Send a `user.message` asking the agent to stop its runs, or wait until each run has ended.
2. Confirm that every run has its `workflow_run.status_ended`.
3. Once the session is `idle`, send the archive or delete request.

Be careful with the waiting option if a run is paused. A paused run ends by itself only when its lifetime passes, so asking the agent to stop it saves you that wait. Claude Managed Agents is in beta (header `managed-agents-2026-04-01`).